**Can a request's `allowed_domains` override our organization's domain settings?**

Our admin configured domain restrictions in the Claude Console. I figured the list on my web search tool in a Claude API request would take priority for that call.

**Answer:** It doesn't override them; the two levels work together. The `allowed_domains` you send in a request must be a subset of the organization-level allowed list, and any entry outside that list makes the API return a validation error.

Blocked domains are enforced too. If your request's allowed list contains a domain that the organization blocks, the request is rejected with a `400` error that names the conflicting entries. A request's allow list can narrow the organization's permitted domains, but it can't widen them.